**What are my options for the layout that members get in Claude Desktop under Claude for Government?**

Use the **Claude Desktop home** setting on the admin portal's **Config** page. Anthropic sets its default, and it needs Claude Desktop 1.52386.0 or later. The choices:

- **Standard**: Chat and Cowork (longer tasks that Claude works through on its own) combined.
- **Simple**: Chat.
- **Chat only**: Chat without Advanced file analysis.
- **Off**: Code only.
- **Separate settings**: the Chat, file analysis, and Cowork switches decide.

If your agency picks anything besides **Separate settings**, that choice overrides those switches, unless a level above has locked one. From November 10, 2026, members whose settings give them Cowork get **Standard** in Claude Desktop 4.29.0 or later.